**Lab exercise: from an empty Go module to a first Claude API call**

By the end of this exercise you will have a Go program that sends one request to Claude Opus 5.6 and reports whether it succeeded.

*Step 1: add the dependency.* Inside your module, fetch Anthropic's Go SDK. The path ends in `/v2`:

```bash
go get github.com/anthropics/anthropic-sdk-go/v2
```

*Step 2: pick your imports.* The path `github.com/anthropics/anthropic-sdk-go/v2` gives you the package named `anthropic`, which holds the client and the message types. A second path, `github.com/anthropics/anthropic-sdk-go/v2/option`, holds client options such as `option.WithAPIKey` and `option.WithHeader`. This exercise sets no options, so only the first import appears below.

*Step 3: provide credentials outside the code.* Calling `anthropic.NewClient()` with nothing between the parentheses makes the SDK find credentials in the environment. It accepts an `ANTHROPIC_API_KEY` variable, an `ANTHROPIC_AUTH_TOKEN` variable, or a profile created by `ant auth login`. For local development this is the preferred setup, and it keeps you from writing a key into the file, which you should avoid.

*Step 4: send the request.* `client.Messages.New` takes a context and an `anthropic.MessageNewParams` value, and it returns a response and an error.

```go
package main

import (
    "context"
    "fmt"
    "log"

    "github.com/anthropics/anthropic-sdk-go/v2"
)

func main() {
    client := anthropic.NewClient()

    response, err := client.Messages.New(context.Background(), anthropic.MessageNewParams{
        Model:     "claude-opus-5-6",
        MaxTokens: 16000,
        Messages: []anthropic.MessageParam{
            anthropic.NewUserMessage(anthropic.NewTextBlock("What is the capital of France?")),
        },
    })
    if err != nil {
        log.Fatal(err)
    }
    fmt.Println("content blocks received:", len(response.Content))
}
```

*Check your work.* Confirm that `err` is tested before `response` is touched and that no key string appears anywhere in the program.